**Q: Which events tell me about product data or synced files being deleted across the org, and do they mean the deletion has finished?**

It depends on the event. In the Compliance API feed (`GET /v1/compliance/activities`), `org_product_data_deletion_requested` records that deletion of a product's data for all members of the organization was requested. It marks the request, not a completion.

Synchronized files have a pair of types. `org_sync_deleting_synchronized_files_started` means the organization started deleting synchronized files, and `org_sync_synchronized_files_deleted` means the files were deleted.

```http
GET /v1/compliance/activities?activity_types[]=org_sync_deleting_synchronized_files_started&activity_types[]=org_sync_synchronized_files_deleted
```